The owner of a regional bakery chain has two worries before meeting her accountant: how much the business really earns, and whether it can cover what it owes soon. She wants to know which numbers a Claude skill could produce for each.

In the analyzing-financial-statements skill from Anthropic's claude-cookbooks repository, those worries map to two categories. Earnings fall under profitability ratios, of which there are five: ROE (return on equity), ROA (return on assets), gross margin, operating margin and net margin. Ability to meet near-term obligations falls under liquidity ratios, of which there are three: the current ratio, the quick ratio and the cash ratio. She would supply her financial statements and specify these ratios, and the skill calculates them and provides industry-standard interpretations.